**Switch automatically in Claude Code's `/config`**

**Switch automatically** is a choice for the **Switch models when a message is flagged** setting in Claude Code's `/config`. Selecting it lets subagents that Claude starts with the Agent tool move to a fallback model when a safety classifier flags their request. The choice is not limited to subagents: your main conversation then also switches without asking. A subagent can still fail if no fallback model is available for the flagged request.